**Q: What order do the parts of a Claude for Legal dashboard go in?**

Six parts, top to bottom, as fixed by the dashboard template (`references/dashboard-template.md`) in Anthropic's claude-for-legal repository:

1. Title and metadata, in one line: what this is, when it was generated, and what it covers.
2. Summary stats, meaning the counts that matter, color-coded.
3. The reviewer note, with sources, scope, flags and before-relying items.
4. One or two charts.
5. The table.
6. The decision tree, a "What next?" block with the same options as the text output.

The template also says "No clever layouts." Every dashboard is meant to look the same so that the reader knows where to look.